**Scheduled tasks capability, formerly Routines (Claude Enterprise custom roles)**

Scheduled tasks, previously named Routines, is a capability in Claude Enterprise custom roles. It gives members the ability to create scheduled and webhook-triggered routines that run Claude Code autonomously in the cloud. Its reach goes beyond Claude Code: turning it off also turns off scheduled tasks for Cowork in the cloud and scheduled routines in the new unified Claude experience, which combines chat and Claude Cowork.